**Claude Opus 5.5 compatibility, inbound and outbound**

Claude Opus 5.5 has two lists for replayed `thinking` blocks.

- **It reads:** Claude Opus 5; earlier Opus, Sonnet and Haiku models; Claude Sonnet 5.5; Claude Haiku 5.5.
- **The other models that read its blocks:** Claude Fable 5.1, Claude Mythos 5.1, Claude Fable 5.2, Claude Mythos 5.2, Claude Opus 5.6 and Claude Sonnet 5.6, and no further model.

These pairings hold on every platform that offers both models, including Amazon Bedrock and Microsoft Foundry. Account rules still apply.